A Pydantic class that already describes the desired answer can be handed straight to the Claude API from Python as the schema for structured outputs, the feature that makes Claude's reply follow a schema. The class goes into `output_format`, the call also gets `model`, `max_tokens` and `messages`, and the result is read from `parsed_output` on the response. The Python SDK method that accepts these arguments is `client.messages.parse()`.

```python
from pydantic import BaseModel


class Classification(BaseModel):
    category: str
    confidence: float
    tags: list[str]
    sentiment: str


client = Anthropic()
response = client.messages.parse(
    model="claude-opus-5-6",
    max_tokens=1024,
    messages=[{"role": "user", "content": "Classify this feedback: Support answered within minutes."}],
    output_format=Classification,
)
result = response.parsed_output
```